The Sales/BD (business development) tear sheet in the S&P Global plugin lists its parts in priority order. Company Header comes first, Company Overview second, Strategic Priorities & Management Commentary third and Financial Snapshot fourth, with further parts after those. The order also serves as the rule for trimming: "Cut from the bottom if space is constrained." Material placed lower in the list is therefore dropped before anything placed above it.